Managing groups for a single Claude Enterprise organization does not demand a key spanning the whole parent organization. The groups available to that one organization are within reach of its own Admin API key, which can carry `read:rbac_groups` and `write:rbac_groups`. A complete inventory is a different matter: to reach every group, use a key that works across all organizations.